**When questions come back before any results**

Owen, who handles finances for a small brewery, sent his first reconciliation request in Claude Cowork and expected a finished report. Claude replied with questions about his accounts. He wondered whether he had written the request badly.

This is expected in Cowork, the workspace in Claude. After the initial prompt, Claude may ask clarifying questions about the user's accounts. It may then build a plan, which appears in the sidebar for review. These steps help Claude reconcile more thoroughly and produce a more complete output.

Owen's next moves are simple. He answers the questions about his accounts, then looks at the sidebar and reads the plan to see how Claude intends to work through his bank statement and chart of accounts, the list of accounts that his books use.